**Q: If a `/math-proof:siege` worker on the closing task only manages a special case, I assume it should report nothing?**

It should report it. The closing task is the file the judge writes in escalated rounds (from round ESC_ROUND) asking for a complete proof of the missing statement, the proof's one remaining step, or an explicit counterexample. The math-proof plugin's siege skill requires that file to contain an explicit sentence on partial results. A proof for only some of the cases the statement covers, such as a sub-class of its objects or a sub-range of its parameters, does not answer the question. The same sentence adds that such a proof should still be reported if it is all that was found.